An email from Anthropic about a disabled key sits for two days in a shared inbox at a grant-writing software company. Everyone assumed that the foundation which owns the key had received the same message.

It probably hadn't. With Enterprise Frontier Safeguards (EFS) offered through a platform, Anthropic usually emails the platform's organization, and not the customer, when a key is revoked or disabled or when a bucket fails its daily check. Passing the news on falls to the company. The foundation holds the key, so it needs to be told in order to fix the failure in its own cloud account.

The email should not be the only alarm. The company also asks every customer that has its own bucket to check that new objects keep arriving in it.